# Handoff letter to a new workspace administrator

You're taking over our Claude Platform organization, which runs on legacy zero data retention (Legacy ZDR). Sooner or later someone will ask you to set up customer-managed encryption keys (CMEK), so here is what to know first.

None of our Legacy ZDR workspaces can accept a key as it stands. CMEK encrypts data that is stored, and under Legacy ZDR Anthropic doesn't store our prompts or responses. Only two kinds of workspace are eligible: one with **Standard data retention** (30 days), and one that uses Enterprise Frontier Safeguards (EFS), which is in beta.

This doesn't force the whole organization to change. You pick a workspace, switch it to Standard data retention, and give it the key. Every other workspace stays on Legacy ZDR. The workspace you picked can't have retention turned off later, so get agreement from its owners before you begin.

The switch isn't a separate project. When you follow the CMEK setup, its attach step has you do three things: switch the workspace to Standard data retention, attach the key, and accept the data retention terms. Make sure that whoever runs this step is ready to accept those terms.

Be most careful with the default workspace. Once it has a key, retention there can't be turned off, and that includes requests from people who didn't choose a workspace. Before you run the attach step, check the workspace name and confirm whether it is the default one.